For refactoring work in which code should become simpler and keep the same functionality, the official Claude Code plugin is code-simplifier. For developing a feature through an end-to-end workflow that uses agents, the official plugin is feature-dev. These descriptions come from the plugin list that the claude-automation-recommender skill, part of the claude-code-setup plugin, keeps for recommending Claude Code automations.